**Q: Using fast mode on Opus 4.8. What do I change to keep it?**

Change the model ID and leave the speed setting alone. Anthropic's changelog, in an entry dated October 30, 2026, announced that fast mode for Claude Opus 4.8 ends on November 30, 2026, and directs developers who want to keep fast mode to migrate to Opus 5.5. Fast mode is what a request asks for with `speed: "fast"`.

The migration has two parts:

- Model: replace `claude-opus-4-8` with `claude-opus-5-5`.
- Speed: keep `speed: "fast"` exactly as it is.

Requests that still pair `claude-opus-4-8` with `speed: "fast"` after November 30, 2026 return an error, so an app that sends them needs the model change in place by then to avoid failures.